A consultancy sells an infrastructure-cleanup agent to clients on different clouds. One client buys through AWS, another through Google Cloud and a third through Microsoft. The lead developer needs to know whether Claude can request shell commands in all three places, or whether some clients need a custom substitute.

The Claude bash tool is offered on every model through the Messages API. The platforms are the Claude API, Amazon Bedrock, Amazon Bedrock (bedrock-runtime), Claude Platform on AWS, Claude Models on Google Cloud in both the Anthropic managed and Google managed forms, and Microsoft Foundry. Its status is stable on each of them.

No substitute is required. The current tool version is `bash_20250124`, declared in Python on the Claude API as follows:

```python
tools=[{"type": "bash_20250124", "name": "bash"}]
```

Because bash is a client tool, the consultancy's application supplies the shell session and runs the commands.